For a birdwatching app that answers questions about recent sightings, one developer has been running a small search proxy and a page downloader on a rented server, then pasting the output into prompts for Claude. Maintaining that plumbing takes more time than the app itself.

On the Claude API, server tools cover this job. They are tools that Anthropic runs, such as web search and web fetch, so the app receives the call and its result without handling execution. All server-executed tools share one set of mechanics: the `server_tool_use` block that records a call, `pause_turn` continuation for long-running turns, turns that mix server tools with client tools (the ones the app's own code runs), Zero Data Retention (ZDR) eligibility, and domain filtering. A web search tool is declared in the request's `tools` array:

```python
tools=[{"type": "web_search_20250305", "name": "web_search", "max_uses": 10}]
```